**Blocking a GitHub marketplace that can be addressed several ways**

One GitHub repository can reach Claude Code as `owner/repo` shorthand or as a git URL. An administrator's block accounts for this: listing the repository as a `github` marketplace source also stops a `git` URL to it, and listing it as a `git` source also stops other spellings of that github.com repository. For `url`, `file`, and `directory` sources, the block covers the same URL or the same path. These rules describe `blockedMarketplaces`, the blocklist policy setting.